**Picking a model when recent thinking must outlast a summary**

For a long-running conversation where older messages get summarized by the Claude API and the latest turns keep their thinking, the model has to come from a list of nine. The 5-5 versions are `claude-opus-5-5`, `claude-sonnet-5-5` and `claude-haiku-5-5`. The 5-6 versions are `claude-opus-5-6` and `claude-sonnet-5-6`. The remaining four are `claude-fable-5-1`, `claude-mythos-5-1`, `claude-fable-5-2` and `claude-mythos-5-2`. These are the models supported for compaction with preserved thinking, a beta capability under the header `compact-2026-09-04`.